**`ant apply` is an agents-only tool, right?** *I'd like our environments and deployments under pull-request review as well, and I assumed that meant writing my own sync script.*

It covers more than agents. `ant apply` manages six kinds of Claude API resources from files in your repository: agents, environments, skills, memory stores, deployments and vaults. Since the definitions are ordinary files, a change to any of them goes through the same review as your code.

The first time a file is applied, the command creates the resource. After you edit the file, a later run updates that same resource, using the IDs recorded in the `claude-lock.json` file that you commit. The command needs CLI version 1.30.0 or later, and vault files need 1.34.0 or later.